Salespeople who need to confirm a product's functionality mid-conversation with a prospect can answer while the customer is still paying attention if they don't have to message 10 different colleagues. One startup met this need with Claude Tag in its customer experience (CX) Slack channel, which "exploded in popularity." AI engineering manager Nancy Jin described Claude Tag as basically acting as the company's "central knowledge base." The company, profiled in the November 13, 2026 Claude Tag guide for startups, is Campfire, maker of an AI-native ERP for finance teams.